**Q: Which Admin API call returns the Terraform for an EFS Cloud Storage bucket? Or does registering the bucket through the API create it for me?**

Neither happens. For Enterprise Frontier Safeguards (EFS, in beta) customer-owned storage on Google Cloud Storage, you create the bucket with Terraform on both paths, and the Terraform file comes from the Claude Console, where an Organization Admin gets it. The Admin API path goes in this order:

1. Register the bucket with the Admin API.
2. Create it with the Terraform file from the Claude Console.
3. Activate it with the Admin API.

On the Claude Console path, you create the bucket with Terraform and connect it in the Console. Either way, plan for an Organization Admin's step in the Console.